`external_key_id` on the `anthropic_beta_workspace` resource of the Anthropic Terraform provider (public beta) holds the ID of a customer-managed encryption key (CMEK) configuration. When it is set, data stored for the workspace is encrypted with the referenced key. Key configurations are created with the External Keys API, and the organization must have CMEK enabled. The field is write-once: after a key is attached, it cannot be detached or replaced. Rotation is done on the underlying key in the cloud KMS, and `external_key_id` stays the same.